The daily morning brief described on Anthropic's Claude for sales page is produced by a scheduled Claude task. The task reads the seller's calendar, finds each external meeting, and sends a brief to Slack. Five things go into the brief: attendee bios, the seller's last email threads, open opportunities in HubSpot, recent company news, and three talking points.